When a Claude Managed Agent edits a file in the directory where a memory store is mounted, the change does not stay confined to the session container. It is saved to the memory store itself, a public beta feature for text kept across sessions. The agent's edit is tracked just as a developer's host-side `memories.update` call would be: it yields an immutable snapshot called a memory version, with an ID beginning `memver_`.